An agent that sorts app store reviews begins with light reasoning, then needs more of it plus an extra lookup function. Both changes break prompt caching, so the developer asks when they hurt least.

Anthropic measured this on August 24, 2026, with a triage agent on Claude Sonnet 5, the 5-minute cache, and five sessions per arm. Two arms started at low effort, switched to the default effort, and added one tool. Making those changes mid-session, at requests 12 and 17, cost $0.95 per session. Making both on the first request after the first compaction (the summarization of a long history) cost $0.75. An unchanged arm at default effort cost $0.81; the cheaper arm's edge over it reflected its low-effort requests and second compactions in the unchanged arm, not caching.

One caution: in November 2026, adding a tool after compaction got a 400 error on Claude Opus 5.5 and Claude Fable 5.2 with `prefix_mismatch_behavior` at `"error"`.